# What the activity feed shows about plugin archive downloads

In the Plugins API, which Anthropic offers only to Claude Enterprise organizations without HIPAA readiness enabled, a request to `GET /v1/organizations/plugins/{plugin_id}/versions/{version}/content` retrieves the `.zip` archive of a single Plugin Version in the exact form in which it is stored. The endpoint is called Download Plugin Version Archive. Whether a call to it leaves a trace on the Compliance API activity feed depends first on whose plugin is fetched.

Plugins that the organization owns leave no trace there, because downloads of organization-owned plugins are not recorded.

Plugins in members' personal marketplaces are treated differently. All three read scopes that the endpoint accepts, `read:plugins`, `read:org_audit` and `read:compliance_org_data`, can fetch their files, and this reach extends to files that claude.ai's admin settings do not show. A download of this kind can appear on the feed as a `claude_plugin_archive_accessed` event. The event identifies four things: the key, the plugin, the version and the member.

Three limits apply to that event. The feed records it only while activity events are captured for the plugin's organization. Even during such a period, a record is not guaranteed. And delivery of the archive does not wait on the record, since the files are served whether or not the download is recorded.

It follows that a missing `claude_plugin_archive_accessed` event does not show that an archive went untouched. The plugin may be organization-owned, event capture may have been inactive for its organization, or the download may have gone unrecorded while capture was active.